**`{"type": "unrestricted"}` networking**

In a Claude Managed Agents environment, the reusable container spec that sessions run in, this networking setting allows the agent to reach any location on the internet:

```python
"networking": {"type": "unrestricted"},
```

The Claude Cookbook data analyst agent, written in Python, uses it so that the agent can load plotly from its CDN. Because the access extends far beyond that one CDN, production deployments should use a host allowlist instead.